**Short prompts, very long generated reports. Does the Claude API tell me anything about limits on the generated side?** *New to this, so apologies if it's obvious.*

Generated text counts as output tokens, and Claude API responses include a trio of headers for them:

| Header | What it reports |
| --- | --- |
| `anthropic-ratelimit-output-tokens-limit` | Maximum output tokens permitted in any rate limit period |
| `anthropic-ratelimit-output-tokens-remaining` | Output tokens left before rate limiting starts |
| `anthropic-ratelimit-output-tokens-reset` | When the output token limit is fully replenished |

Two format details will save you debugging time. The remaining count is approximate, because it's rounded to the nearest thousand. The reset value is a point in time written in RFC 3339 format, so parse it as a timestamp.